Claude Code runs the same underlying engine on each of its surfaces: the command-line interface (CLI), Desktop, VS Code, JetBrains, the web, and mobile. Each surface is tuned for a different way of working, and one project can be handled from several of them. For local sessions in the CLI, Desktop, and the IDE extensions, the settings, `CLAUDE.md`, and `.mcp.json` files are shared, because all of those surfaces read the same files.